# Case Study: Reading the Results of an Organization-Wide Claude Design Move

Priya is an Owner of an Enterprise organization leaving standalone Claude Design, which closes on December 14, 2026. She had two routes for getting design systems into Claude, the same ones that apply to projects: let each design system's owner move it, or move everything at once as an organization owner. She chose the second and ran "Move everything." For organizations with the HIPAA-ready configuration, that action by an Owner or Primary Owner is the only way design systems move.

A week later she opens the Claude Design menu in Claude and chooses "View last move." This view shows the most recent organization-wide move regardless of its age, so she treats each reason as possibly out of date. Three design systems are listed as unable to move.

**Entry one cites a file problem.** Anyone who can edit a design system can fix trouble with its files or size. Priya has no edit access, so she asks its owner.

**Entry two says the design system owner's role doesn't include design systems.** This one is hers. Some reasons need an organization Owner, another example being Design systems turned off for the organization. She fixes the role, and the design system is then moved again.

**Entry three reads "Private," with no name and no owner.** Being an Owner doesn't reveal it, because the label appears for any design system the viewer can't open. Priya asks everyone in the organization to check their own design systems.